A board-game companion app sends the same 20,000-token rulebook with every player question, using prompt caching, which stores a repeated prompt portion for reuse. The developer notices the studio's reserved Claude API input throughput drops sharply on a session's first question and barely moves afterward.

Priority Tier, the legacy prioritized service tier available only under an existing commitment, weights cached input when counting usage against capacity. A token read from the cache counts as 0.1 tokens. A token written counts as 1.25 tokens with a 5-minute TTL (time to live) and 2.00 tokens with a 1-hour TTL.

| Rulebook operation | Capacity used |
| --- | --- |
| Write, 5-minute TTL | 25,000 |
| Write, 1-hour TTL | 40,000 |
| Read | 2,000 |

The first question pays for the write, and later ones are reads. These figures count Priority Tier capacity; the price of a cache read differs by model. New commitments are no longer sold.